Running Amazon Ads and Walmart Connect retail media from Claude is the job of a plugin that connects through a hosted MCP (Model Context Protocol) server. Adspirer hosts that server, which its listing calls the Retail Ads MCP server. In the Claude plugin marketplace on claude.com, the plugin that uses it appears under the name Adspirer Retail Ads.